**`--bg` and `--cloud` combined with `claude -p`**

`--bg` does not work alongside `-p`, the flag for non-interactive Claude Code runs: Claude Code rejects the pair with an error that names the conflict. `--cloud` behaves in two ways depending on its argument. Given a task description together with `-p`, it is rejected with the same kind of error. Given a session ID together with `-p`, it is accepted, and Claude Code queues a message into that cloud session and then exits.